**Spotting hooks aimed at a removed tool**

Hook configurations in Claude Code may still refer to the `MultiEdit` tool, which no longer exists because it was removed. To point out hooks whose matcher lists that tool and nothing else, the Claude Code 2.1.359 release of January 5, 2027 added a warning. The place to see it is the `/status` command, so running `/status` on version 2.1.359 is the way to find these leftover hooks.